The dcf-model skill in Anthropic's financial-services repository tells Claude not to arrange the scenario assumptions of a discounted cash flow (DCF) model like this:

```csv
Assumption,Bear,Base,Bull
Revenue Growth FY1,10%,13%,16%
Revenue Growth FY2,9%,12%,15%
```

With the three scenarios as columns, a reader struggles to follow how assumptions evolve from year to year within one scenario. The skill asks for a separate block for each of Bear, Base and Bull, and within each block the assumptions run horizontally across the projection years.